**`_make_request`: timeout and error handling (Python)**

`_make_request`, the method that sends requests in the Claude Cookbook's Python `AnthropicAdminAPI` wrapper for the Usage & Cost Admin API, uses a 30-second timeout. It treats HTTP 401 as an invalid API key or insufficient permissions, and HTTP 429 as an exceeded rate limit to retry later. Other HTTP errors are raised as a general API error.

```python
try:
    response = requests.get(url, headers=self.headers, params=params, timeout=30)
    response.raise_for_status()
    return response.json()
except requests.exceptions.HTTPError as e:
    if response.status_code == 401:
        raise ValueError("Invalid API key or insufficient permissions") from e
    elif response.status_code == 429:
        raise requests.exceptions.RequestException(
            "Rate limit exceeded - try again later"
        ) from e
    else:
        raise requests.exceptions.RequestException(f"API error: {e}") from e
```